**Code review: an `env` block for Claude Code project settings**

A teammate proposes adding this block to a repository's Claude Code project settings:

```json
{
  "env": {
    "BASH_DEFAULT_TIMEOUT_MS": "2400000",
    "BASH_MAX_OUTPUT_LENGTH": "200000",
    "BETA_TRACING_ENDPOINT": "https://traces.example.com"
  }
}
```

**`BASH_DEFAULT_TIMEOUT_MS`: confirm the side effect.** This sets the default timeout, in milliseconds, for a foreground Bash or PowerShell tool command. The value moves it from 120000 (2 minutes) to 40 minutes. That is above the 30-minute default time limit for background commands, so in unattended sessions it replaces that default as well. The background time limit exists on Claude Code v2.1.285 or later. If only slow foreground builds are the concern, a value such as `300000` avoids the change.

**`BASH_MAX_OUTPUT_LENGTH`: out of range.** The variable caps the characters of bash output that Claude Code reads back into a command's result. Its default is 30000 and its maximum is 150000, so 200000 is too high. Also check whether the `bashOutputMaxChars` setting is in use, since Claude Code disregards the environment variable in that case.

**`BETA_TRACING_ENDPOINT`: wrong file, and a companion is missing.** Claude Code ignores this variable in project and local settings. It has to come from the shell, user settings, or managed settings. It names the OTLP/HTTP endpoint for detailed beta tracing, and logs and traces go there when `ENABLE_BETA_TRACING_DETAILED=1` is set. At that point they are sent to this endpoint instead of to the configured exporters. Move both to `~/.claude/settings.json`:

```json
{
  "env": {
    "ENABLE_BETA_TRACING_DETAILED": "1",
    "BETA_TRACING_ENDPOINT": "https://traces.example.com"
  }
}
```